A veterinary telehealth company opens a second support center and needs its network added to those allowed to reach Claude. The developer looks for a call that appends one entry.

The Claude Admin API (beta) works by replacement. `POST /v1/organizations/ip_allowlist` overwrites the whole IP allowlist and requires two fields: `ip_ranges`, with every range that the list should hold, and the `ip_ranges_version` from a prior read. In the Python SDK, the developer reads first and then sends the old ranges plus the new one:

```python
import anthropic

client = anthropic.Anthropic()
current = client.beta.organization.ip_allowlist.retrieve()

client.beta.organization.ip_allowlist.update(
    ip_ranges=[*current.ip_ranges, "203.0.113.0/24"],
    ip_ranges_version=current.ip_ranges_version,
)
```

Sending only `203.0.113.0/24` would ask to drop everything else. Any range that is left out is removed, so a single request can block the organization's users and its other systems.